**TypeScript SDK, Claude Managed Agents. Is the dynamic workflows switch a tool config or something separate?**

Separate. It is the `multiagent` field, a sibling of `name`, `model`, `system` and `tools` in the beta create call. Dynamic workflows let the agent write a program that runs many agents in phases in the background. A contract-review agent with web access turned off looks like this:

```typescript
const agent = await client.beta.agents.create({
  name: "Contract Reviewer",
  model: "claude-opus-5-6",
  system: "You review contracts. When you're asked to review more than a few contracts, start a workflow run that reads them in parallel and combines the findings. Review one or two contracts yourself, without a run.",
  tools: [{
    type: "agent_toolset_20260401",
    default_config: { permission_policy: { type: "auto" } },
    configs: [{ name: "web_fetch", enabled: false }, { name: "web_search", enabled: false }],
  }],
  multiagent: { type: "multiagent_20261001", workflows: { type: "enabled" } },
});
```

The SDK adds the `managed-agents-2026-04-01` beta header automatically. This type is not accepted on Amazon Bedrock, which takes only `coordinator`.